**Q: What JSON do I need so that Claude for Desktop launches my Ruby MCP server?**

Add an entry under `mcpServers` in `claude_desktop_config.json`, Claude for Desktop's configuration file. For a Model Context Protocol (MCP) server in `weather.rb`, the macOS/Linux version is:

```json
{
  "mcpServers": {
    "weather": {
      "command": "bundle",
      "args": ["exec", "ruby", "weather.rb"],
      "cwd": "/ABSOLUTE/PATH/TO/PARENT/FOLDER/weather"
    }
  }
}
```

This tells Claude for Desktop two things: there is an MCP server named "weather", and the app launches it by running `bundle exec ruby weather.rb` in the directory given by `cwd`. Replace the placeholder with the absolute path to your project directory. On Windows, write that path with double backslashes or forward slashes. Then save the file and restart the app.